Workspace scope is the sharing model for Agent Skills distributed through the Skills API, the Claude Platform endpoints for uploading, versioning and managing Skills. Once a Skill is uploaded this way, all members of the workspace can use it. There is an exception to keep in mind: on Claude Models on Google Cloud (Anthropic managed), Skill sharing works differently, so the workspace-wide rule should not be assumed there.